**The `@tool` decorator and its three arguments**

`@tool` turns an async function into a custom tool in the Python Claude Agent SDK. It takes three arguments in order: the name the model sees, a description that tells the model when to use the tool, and an input schema, which is auto-converted to JSON Schema.

```python
@tool(
    "search_company_news",                    # name the model sees
    "Search recent news coverage about...",   # when to use it
    {"company": str, "topic": str},           # input schema
)
async def search_company_news(args: dict) -> dict:
    return {"content": [{"type": "text", "text": "..."}]}
```